**Can I write my own note into a blank Claude thinking block before sending it back? And is blank the same as redacted?**

The note does nothing: the Claude API ignores text added to an empty thinking block. The block needs no repair either. A `thinking` field that is an empty string can turn up under any `display` value (the setting that controls what thinking text you see), and the block is valid as long as it has a `signature`.

Blank and redacted are separate cases. An empty block from `display: "omitted"` is still of type `thinking`. A `redacted_thinking` block is its own type, with encrypted data and no text, which the API can return when part of the reasoning is redacted for safety. Send both kinds back unchanged.